To begin building an MCP server with Claude's help, a user can either phrase the request in plain language or type a command. The request "help me build an MCP server" causes the entry skill to trigger, and the direct command is:

```
/mcp-server-dev:build-mcp-server
```

Both routes lead to the `build-mcp-server` skill, the front door of Anthropic's `mcp-server-dev` plugin.